Neither zero data retention (ZDR) nor HIPAA covers the documents, images and datasets that a developer uploads to Claude Platform for reuse across requests. Those uploads go to the endpoint `/v1/files`, which belongs to the Files API, the feature that exchanges a file for a reusable `file_id`. "Not eligible" is the Files API's listed status in both categories, so the answer is the same whichever of the two a developer checks.